**Managed Agents is Opus-only, isn't it? I'd rather use a Haiku or Sonnet model.**

You can use either family. Claude Managed Agents (beta) supports these models:

- **Haiku:** `claude-haiku-5-5`, `claude-haiku-4-5-20251001`
- **Sonnet:** `claude-sonnet-5-6`, `claude-sonnet-5-5`, `claude-sonnet-5`, `claude-sonnet-4-6`
- **Opus:** `claude-opus-5-6`, `claude-opus-5-5`, `claude-opus-5`, `claude-opus-4-8`, `claude-opus-4-7`, `claude-opus-4-6`, `claude-opus-4-5-20251101`
- **Fable:** `claude-fable-5-2`, `claude-fable-5-1`, `claude-fable-5`
- **Mythos:** `claude-mythos-5-2`, `claude-mythos-5-1`, `claude-mythos-5`, `claude-mythos-preview`

That is twenty model IDs across five families. Copy the ID exactly as written: two of them, `claude-haiku-4-5-20251001` and `claude-opus-4-5-20251101`, end in a date, while the others do not. The feature uses the beta header `managed-agents-2026-04-01`.